**`claude_command_created`, `claude_command_deleted`, `claude_command_replaced`**

These three activity types in the Claude Compliance API feed (`GET /v1/compliance/activities`) cover the lifecycle of a command. `claude_command_created` records that a command was created, `claude_command_deleted` that one was deleted, and `claude_command_replaced` that one was replaced. All three share the same identifying fields, `command_id` and `command_name`. Each of those is an optional string that can also be null, so code that reads the feed should handle a missing or null value in either one.